**Which key was pressed, and which way did the screen turn?**

Felix is reproducing a landscape bug that Claude hit while using the iOS Simulator in Claude Desktop. He can see that a rotation and a key press happened, but he needs the direction and the key.

The answer is in `sdk_host.action_state`, an attribute of Claude Code's OpenTelemetry event `claude_code.host.mobile_simulator.action` (Claude Code v2.1.213 or later). On `press_key`, `set_appearance`, `set_keyboard` and `rotate` calls, it holds the option that the action named, such as `"return"` for the key pressed or `"left"` for the rotation.

The attribute means something else on `tap` calls that pick an on-screen element by its text. There it names the element property that the call compared with the text: `"label"` (the default), `"value"` or `"role"`. The text itself isn't in this event.